When a company on Claude Enterprise wants members to experiment with skills and plugins freely, and it has a CoE or champions group that can vet them, it can place the review at the point of promotion to the whole organization. It leaves Skill sharing on and sets Publishing to "Requires review", so submissions stay out of the organization library until approved. This arrangement is the posture called "Open build, reviewed spread".